**Reading the numbers: Postman and Agent Mode**

Postman is a medium-sized North American software company that uses the Claude Platform with AWS as its partner. Its AI assistant for API workflows, Agent Mode, runs on Claude models by default. The figures below differ in origin, so each is listed with its attribution.

**Scale, as stated in Anthropic's customer case study**
- More than 40 million developers use Postman to build, test and manage APIs.
- The organizations using it number 500,000.
- Those users include 98% of the Fortune 500.

Large enterprises shaped Postman's choice of model provider. CEO Abhinav Asthana said that Claude's availability through Amazon Bedrock and Anthropic's "mature enterprise governance story" matter a lot in conversations with Fortune 500 teams. Anthropic's approach to information usage and organizational governance also aligned with what Postman's customers expect, which made trust and fit part of the decision alongside raw performance.

**Workload, from Postman's 2025 State of the API report**
- The report found that 69% of developers spend more than 10 hours a week on API-related work.
- It identified testing, development and documentation as the most time-consuming activities.

**Savings, as estimated by Postman**
- Agent Mode can save an individual developer up to 1,150 hours per year.
- For a 10-person team, that translates to nearly $1 million in annual cost savings.

The savings figures are Postman's estimates of what Agent Mode can do, and the hours figure carries the qualifier "up to."